**Q: Writing typed structs for Claude Enterprise RBAC groups, members and roles. Targeting `anthropic-version: 2026-10-21`. Field names I should map?**

Three RBAC (role-based access control) response fields have new names on API version `2026-10-21`:

- RBAC groups return `role_ids` instead of `roles` on create, list, retrieve and update.
- RBAC group members return `rbac_group_id` instead of `group_id` on list, add and remove.
- RBAC roles return `display_name` instead of `name` on list and retrieve.

The old fields are absent from these responses and no error mentions it, so a struct mapped to an old name finds nothing to read. Newer Anthropic SDK and `ant` CLI releases send this version by default. In the SDKs, the endpoints are `.rbac_groups` and `.rbac_roles` under `client.beta.organization`.